**Why changing modes may not rescue a failing Code session**

A Code session in Claude Desktop on third-party (3P) whose turns already failed on rejected Auto mode review requests continues to send the review's `anthropic-beta` value to the LLM gateway. For that reason, moving the same session to **Manual** mode may leave the failures in place. A second mode offers no escape, since Code sessions in it request the provider's review as long as Auto mode is available, and Claude can move into it unprompted. That mode is **Plan**.